The `/ai-inventory` skill in the ai-governance-legal plugin of Anthropic's claude-for-legal repository instructs Claude not to declare EU AI Act obligations from a table. If a user asks about obligations, Claude is to do the analysis in conversation and route anything that needs a formal record to `/aia-generation`, the plugin's command for producing a full impact assessment. The inventory itself stores each system's role, tier and the basis for each, with no hardcoded table mapping role and tier to obligations.